**Is there a way to get autocomplete while editing Claude Code settings? And if my editor flags a key, is that key definitely wrong?**

For autocomplete, add a `$schema` line that points to the published JSON schema for Claude Code settings:

```json
{
  "$schema": "https://json.schemastore.org/claude-code-settings.json"
}
```

With that line in the file, VS Code, Cursor, and any other editor with JSON schema support offer autocomplete and inline validation as you type.

A flagged key isn't necessarily wrong. The schema sometimes trails the newest Claude Code CLI releases, so a recently documented key can draw a validation warning even though your configuration is valid.